**Q: I bounce between email, docs and spreadsheets all day. If I use Claude in each Microsoft app, do I have to brief it from scratch every time I switch?**

You don't. Claude for Microsoft 365 carries one conversation across Excel, PowerPoint, Word and Outlook and keeps its full context as you move. Anthropic describes a typical sequence: you triage an email in Outlook, open the attachment in Word to draft a memo in your team's template, build the supporting analysis in Excel, and turn it into a deck in PowerPoint. At no step do you need to re-explain what you're working on. Anthropic's stated reasoning is that most work doesn't live in one application, so Claude moves between them as you do.